**Q: In our Claude Team org's plugin settings I see "Audience," "Default access," and "Group access…". Are these three separate permissions?**

They are three labels for one concept, a plugin's availability. In a Claude Team or Enterprise organization, availability decides whether members can see a plugin, install it if they want it, get it installed automatically, or must keep it on.

The label depends on where you are in **Organization settings**. The plugin's row menu calls it **Default access**, and the table calls it **Audience**. For a user group, it appears as **Group access…**. On Enterprise, a group's own **Group access…** setting replaces the organization-wide value for that group's members, so check it when one group sees a plugin differently from everyone else.